**Q: Go and Rust repos. What formatting hooks does claude-automation-recommender suggest?**

One hook per language, each keyed to a single file. The claude-automation-recommender skill belongs to the claude-code-setup plugin, and hooks are commands that run automatically in response to Claude Code events.

A project with `go.mod` gets a recommendation for a PostToolUse hook that runs gofmt, which gives standard Go formatting. A project with `Cargo.toml` gets a recommendation for a PostToolUse hook that runs rustfmt, which gives standard Rust formatting. The skill's quick-reference table sums these up as "gofmt on Edit" and "rustfmt on Edit". The skill is read-only, so it recommends these hooks without modifying files.